**Q: What's the cache-correct way to fork a request? My orchestrator hands a long conversation to a helper call that drafts a recap.**

Copy the parent's `system`, `tools` and `model` verbatim, then append the helper's own content, such as "Write a recap of the work so far," at the end. Claude API prompt caching matches the exact prefix, so a fork that rebuilds any of those three with a difference misses the parent's cache entirely. A reworded system prompt, a trimmed tool list or another model each counts as a difference.

The rule covers any side computation that runs as a separate API call: summarization, compaction and sub-agents alike.